**Q: Has anyone senior at Cox Automotive said publicly why they like Claude?**

Ben Flusberg, Chief Data Officer at Cox Automotive, has. In Anthropic's case study he said, "Claude consistently ranks among the most advanced generative AI models available, and continues to push innovation forward with each update." He also pointed to the choice of models: "The flexibility of having Sonnet and Haiku models easily available via API in Amazon Bedrock lets us optimize for latency, cost, and accuracy based on each specific use case." Those three measures are the same ones on which Claude stood out when Cox Automotive evaluated large language model providers in its sandbox.